**Preparing storage and keys for Enterprise Frontier Safeguards on Claude Platform on AWS**

Enterprise Frontier Safeguards (EFS), a beta feature, is turned on one workspace at a time, but the cloud resources it relies on are added at the organization level. On Claude Platform on AWS, both buckets and keys are added from the Data retention page of the Claude Console, with **Organization** selected at the top of the page.

The two resources carry different weight. A storage bucket of your own is mandatory. An encryption key of your own is a choice, and a workspace that has none falls back to an Anthropic-managed key.

For the bucket, the **Connect storage** dialog arrives with **AWS account ID** already filled in, using the AWS account where you signed up. A team that wants the bucket in some other AWS account changes that ID. The bucket becomes available to workspaces once **Test setup** passes.

For the key, order matters. The sample key policy needs the workspace's compartment ID, so the workspace has to exist first. You then create a customer-managed key in AWS KMS, in the same region as the workspace, and register it with Anthropic under **Encryption keys**.

Registering a key and attaching it are separate actions. Attachment happens later, in the workspace's own Data retention settings, where a created and registered key can be selected under **Encryption key**. That step is permanent, and a key also turns off some features, so the limitations of customer-managed keys are worth reading before the workspace settings are saved.